Keeping session details from your provider in Code, in a Claude Desktop on third-party (3P) deployment that uses an LLM gateway, is done by turning off **Allow Auto mode**. Session details here include rules, folder paths and a user name. **Allow Auto mode** is the setting that replaces the deprecated boolean key for server-side Auto mode checks, `inferenceGatewayAutoModeServerChecks`, whose off value will cover only shell commands outside Auto mode.